`exclude_none=True` matters when serializing an on-demand `compaction` block (the signed summary from the Claude API beta `compact-2026-09-04`) in the Anthropic Python SDK. A plain `model_dump()` adds `citations: null` and `text: null`, and the API rejects the block. The recommended route is `client.beta.messages`. Code that calls `client.messages` and serializes each block itself should use one of these:

```python
block.to_dict()
block.model_dump(exclude_none=True)
```